**What Team and Enterprise members need before running project threads locally**

On a Team or Enterprise plan, connecting a folder isn't the only prerequisite for moving a task from a Claude Code project (public beta) onto your computer. There's an organization-wide requirement too, and it is handled by an Owner. So if you want a thread, the session Claude starts for one task, to work in a folder on your machine instead of in the cloud, ask an Owner to turn on Remote Control for the organization.